Hannah, a QA engineer whose team uses Claude Code through a third-party provider, has been assembling bug write-ups by hand in a text file and deleting API keys from them line by line.

The Claude Code VS Code extension can package the report for her. She types `/bug` or `/feedback` in the prompt box, or clicks `/` and then **Report a problem**. Because she is on a third-party provider, submitting sends nothing to Anthropic; it saves the report on her computer as a local archive under `~/.claude/feedback-bundles/`. The same happens for anyone without Anthropic credentials.

In that archive, known API key and token patterns are redacted. The redaction covers known patterns of those two kinds. Saving the report locally requires Claude Code v2.1.284 or later.